# Memo to Finance: Claude API Cost Lines to Reforecast

Three Claude API changes from late June 2026 affect our forecast, and a fourth affects our capacity assumptions.

**Claude Sonnet 5 price.** Anthropic launched Claude Sonnet 5 (`claude-sonnet-5`), the next Sonnet generation, on June 30, 2026 at $2 / $10 USD per MTok, where MTok means one million tokens. That was introductory pricing at launch. It was made the standard price on August 10, 2026, so the forecast should not treat it as a temporary rate.

**Token volume.** A tokenizer splits text into tokens, the unit in which that price is quoted. Claude Sonnet 5 shipped with a new one that produced approximately 30% more tokens for the same text. As a rough illustration, text that previously counted as 10 MTok would count as about 13 MTok. The exact increase depended on the content and workload shape, so engineering should confirm the figure against our own traffic.

**Fast mode premium.** On June 29, 2026, fast mode was removed for Claude Opus 4.6. Requests to `claude-opus-4-6` with `speed: "fast"` did not return an error. They ran at standard speed and were billed at standard rates instead of premium pricing. Engineering can verify this in the response's `usage.speed` field, which reports the speed used. A team that wanted to keep fast mode had to migrate to Claude Opus 4.8.

**Rate limits.** On June 26, 2026, limits rose across the Claude API. Claude Sonnet and Claude Haiku limits were matched to Claude Opus at every usage tier, and the tiers were consolidated into Start, Build, and Scale. Most organizations moved up a tier, none received lower limits, and no action was required. Our tier and limits appear in the Claude Console at platform.claude.com/settings/limits.